Claude for Google Workspace is Anthropic's product for using Claude in Google Docs, Sheets, and Slides. It opens from the sidebar, so the user keeps working in the app that is already open. For finance users, Anthropic says it lets them pull in market data, filings, and internal research straight from their sources.